**Q: We never set a workspace retention value before our self-hosted Claude Managed Agents database restore forced it to `0`. What do we revert to, and when?**

On Docker Compose, remove `CMA_SANDBOX_WORKSPACE_KEEP` from `.env` so the default applies. On Kubernetes, `0` is the default for `dispatcher.retentionDays`, so leave it. A value that you did note goes into the files of the release running at that time.

Wait until your usual limit has passed since the restore, and on some older releases also until you upgrade again. Sessions idle for longer then lose `/workspace`, so first reset the idle time of those you unpaused.

Apply a change with `helm upgrade` on the sandbox chart, or with `docker compose up --build -d`, which stops running sandboxes.